A retired engineer who speaks both Greek and English taps the microphone icon in the Claude app for the first time, expecting to start talking right away. Instead he is asked to pick a language, and he hesitates, worried he will be stuck with whichever one he chooses. That step is a normal part of dictation, the feature in Claude for iOS and Android that converts speech into a text prompt. On first use, the person needs to select a preferred language. The choice isn't permanent, since it can be changed later in Settings under "Voice and dictation." Both of his languages are supported, though Greek, like every dictation language other than English, is in beta. He picks English for now, speaks his question, and taps the arrow icon to send it.